**Q: Terraform refuses to destroy my `anthropic_beta_skill`. Why, and how do I get past it?**

The cause is most likely `deletion_protection`, a boolean on the Anthropic Terraform provider's `anthropic_beta_skill` resource. It controls whether Terraform refuses to destroy or replace the Claude skill, and it defaults to `true`, so the protection is on even if you never set it.

Getting past it takes two steps. First set the attribute to `false` in the resource and apply that change:

```terraform
deletion_protection = false
```

Then run the destroy or the replacement. The order matters, because the change to `deletion_protection` has to be applied first. Before going ahead, note that destroying or replacing the skill deletes every published version of it.